**"(at capacity)" and "No seats in this organization"**

Two labels in the Claude for Government **Seat tier** dropdown mark tiers that cannot be chosen. **(at capacity)** beside a tier means it has no seats remaining. **No seats in this organization** is a heading, and a tier listed beneath it stays unavailable until the organization is given seats on that tier. The dropdown is on each user's card on the **Users** page.